**If I set `store.allow_unencrypted_credentials` to true on self-hosted Claude Managed Agents, I can always skip the encryption key, right?**

Only in some deployments. The setting defaults to `false` and applies with `store.backend: postgres`. When it is `true`, the server may start without `store.credentials_encryption_key`, and it then keeps credentials in the database as plain text.

A key is still needed in any of these cases:

- The database has had a key at any point.
- You deploy with Docker Compose.
- You set `git.allowed_hostnames`.
- You store OAuth credentials with no secret manager.

On Kubernetes, the Secret holding the server's keys must also contain a `CMA_STORE__CREDENTIALS_ENCRYPTION_KEY` entry, which may be empty.